**Can my organization give people a longer inactivity window?**

*I own an organization in Claude for Government. My team gets signed out after being away for a while. Can I raise the limit for just us?*

Not above what your tenant allows. The relevant setting is **Session idle timeout**, which decides how long a member may be inactive before being signed out, and it covers all products. It accepts values from 15 minutes up to 40,320 minutes (28 days), and the default is 720 minutes (12 hours).

An organization or a group can only shorten the tenant's value. When the tenant hasn't set one, the default acts as your ceiling, so you can go below 720 minutes but not above it. A longer window has to be set at the tenant level.